**A removed field reappears on the next refusal retry**

Imagine a Claude request that sets `speed`, with this pair of fallbacks:

```json
[
  {"model": "claude-opus-5", "speed": null},
  {"model": "claude-sonnet-5-5"}
]
```

The first retry has no `speed`. If it's refused too, the second retry carries the original request's `speed` again, because it's built from the original request plus the second entry alone. Entries never build on each other in the beta client-side refusal fallback middleware of the Claude SDKs.